The claude-api skill gives Claude Code three cost-related commands:

```
/claude-api prompt-audit
/claude-api cost-optimize
/claude-api hillclimb
```

Anthropic suggests starting with prompt-audit after migrating to a frontier Claude model. It scans the prompts, skills and tool descriptions in the working directory, whether application code that calls the Claude API or Claude Code configuration such as CLAUDE.md and skills, and removes common anti-patterns. The cost-optimize command is for a cost audit of an application that uses the Claude API, and hillclimb is for an iterative search over cost and performance driven by an evaluation.